The life of a credential vault in Claude Managed Agents has four stages: the vault is created, a credential for an MCP server is added, that credential is rotated, and the vault is archived. Go code using the SDK's beta namespace has one method for each stage:

- Create: `client.Beta.Vaults.New`
- Add a credential: `client.Beta.Vaults.Credentials.New`
- Rotate a credential: `client.Beta.Vaults.Credentials.Update`
- Archive: `client.Beta.Vaults.Archive`

The last stage looks like this:

```go
_, err = client.Beta.Vaults.Archive(ctx, vault.ID, anthropic.BetaVaultArchiveParams{})
if err != nil {
    panic(err)
}
```